"Where do I say which project, which folder and which login?" asks a Ruby developer at a bike rental company. She wants an agent to work on the code for the docking stations and has so far written nothing but an empty hash.

In Claude Managed Agents, the hash describes a `github_repository` session resource, which is a GitHub repository mounted into a session. Her three questions map to the three fields that sit beside `type`:

- `url` is the repository's address.
- `mount_path` is the location where the repository is mounted.
- `authorization_token` is a GitHub token.

```ruby
{
  type: "github_repository",
  url: "https://github.com/org/repo",
  mount_path: "/workspace/repo",
  authorization_token: "ghp_your_github_token"
}
```

With the Ruby SDK, she places this hash inside the `resources:` array of `client.beta.sessions.create`, swapping in her company's address and a real token.